**Claude Enterprise: do we pay for usage up front or afterward? And can we get cut off mid-month?**

That depends on which kind of Claude Enterprise contract you have. With a sales-assisted contract, token consumption is billed monthly in arrears, so you pay after the usage has happened. With self-serve Enterprise, the order is reversed: you prepay credits, and usage pauses once those credits run out. A self-serve organization should therefore keep an eye on its credit balance, since running dry pauses usage. If you aren't sure which arrangement applies, check your contract, which is the authority on your company's billing terms.